**Q: Whenever Claude Code runs `open` or `osascript` on my Mac with the sandbox on, I get error `-600`. What is that, and can I fix it?**

Those commands, along with tools that open URLs in a browser, need to send Apple Events, which the Claude Code sandbox on macOS blocks by default. The Boolean `sandbox.allowAppleEvents` (default `false`) permits them. It goes in user or managed settings:

```json
{
  "sandbox": {
    "enabled": true,
    "allowAppleEvents": true
  }
}
```

Know the consequences first. Sandboxed commands can then start other applications outside the sandbox without prompting you. They can also send AppleScript commands to apps that are running, Terminal included, subject to the per-app automation-consent prompt that macOS shows (TCC).